# Team Style Guide: Spelling "No Speed" in Eight Anthropic SDKs

**Rule.** When a service uses client-side fallback (the SDK's refusal fallback middleware, which resends a refused Claude request to another model), every fallback entry meant to run at standard speed sets `speed` to null.

**Rejected spellings.** Do not write `"standard"`. That value belongs to server-side fallback, and the middleware expects null, which strips `speed` from the retry. Do not omit the key either. On a fast mode request, an entry without it retries at `"fast"`, and a fallback model that has no fast mode answers with a 400 error. Server-side fallback would have run the same entry at standard speed, which is why the omission is easy to miss.

**Languages where the native null goes straight into the entry.**

- Python: `{"model": model, "speed": None}`
- TypeScript: `{ model, speed: null }`
- Ruby: `{model: model, speed: nil}`

**Languages with an SDK-specific form.**

- C# assigns the property on the parameter object: `new BetaFallbackParam(model) { Speed = null }`
- PHP chains a call: `BetaFallbackParam::with(model: $model)->withSpeed(null)`
- Java passes an empty optional: `.speed(Optional.empty())`
- Go uses extra fields: `ExtraFields: map[string]any{"speed": nil}`
- Rust uses `Nullable::Null`

**For reviewers.** Compare each entry against the line for its language. An explicit null and an absent `speed` are different instructions to the middleware, so an entry that merely skips the field fails this rule in any of the eight SDKs.